Route names on a Claude Enterprise MCP tunnel, such as `docs`, are sent to Anthropic by the tunnel client when it connects. A route is what the proxy uses to forward a decrypted request to an MCP server. Along with the route names, the client reports the tunnel ID, its own version, and the proxy's version. Deployments made with Helm add one more item, the chart version.